**Briefing: Shop by Razorpay on the Claude marketplace**

Shop by Razorpay is a listing on the Claude marketplace, and a user adds it by following its "Add to Claude" link. Razorpay states its purpose in a single line: "Enable Agentic Commerce across Diverse Set of Merchants in India from Product Discovery to Payments". That line fixes both the market and the span of the product. The merchants are in India, and the coverage starts with finding a product and ends with paying for it.

**Reach.** Razorpay says the listing lets users shop across thousands of Indian D2C (direct-to-consumer) brands in one integration. The stores covered run on Shopify, Fynd and other commerce platforms. The figure of thousands of brands is Razorpay's own claim.

**What a shopper can do.** Razorpay names four activities:

- browse products
- compare them
- add items to a cart
- check out

**Where checkout happens.** The last of those activities goes through Razorpay's hosted checkout pages, meaning pages that Razorpay itself hosts. Razorpay describes those pages as secure.

Taken together, the offer is one integration that spans many Indian brands on several commerce platforms and ends on checkout pages that Razorpay hosts.